**Modeling the response in code**

Before writing a parser, Andrej, a backend developer at an online retailer, needs the shape of the data that describes members' saved Claude instructions. The Claude Compliance API returns it from `GET /v1/compliance/organizations/{org_uuid}/user_preferences`, a beta endpoint for Enterprise organizations.

```json
{
  "data": [
    {
      "conversation_preferences": "Always answer in British English.",
      "cowork_global_instructions": "Prefer short status updates.",
      "user": {
        "id": "user_01WxYzAbCdEfGhJkMnPqRsTu",
        "email_address": "jane.doe@example.com"
      }
    }
  ],
  "has_more": true,
  "next_page": "cGFnZV90b2tlbl9leGFtcGxlXzE3MzQ1Njc4OTA="
}
```

The top level has three fields. `data` is an array with one item per member, holding `conversation_preferences`, `cowork_global_instructions` (each a string or `null`) and a `user` object with the member's `id` and current `email_address`. `has_more` is a boolean saying whether there is a further page to request. `next_page` is the token to send as `page` in the next request, and it is `null` on the last page, so Andrej types it as nullable.